The redirect URI rule for publishing a Linked billing app (Claude Platform OAuth, beta) ties each URI to the homepage's hostname, with any leading `www.` dropped. A homepage at `https://www.example.com` therefore allows redirect URIs on `example.com` and on subdomains such as `auth.example.com`. There are two exceptions. URIs on `localhost`, `127.0.0.1`, or `[::1]` are local and needn't match. And when domains your organization has already proven cover both the homepage and every non-local redirect URI, the URIs don't have to be on the homepage's domain.